To tell which chat thread a given Claude call belonged to, the builder of a wedding-planning assistant has been matching timestamps between his database and his traces. He tried adding the thread's label next to `model` and `messages`, which is the wrong place for it.

With OpenTelemetry tracing in the Anthropic TypeScript SDK, a single call can carry a conversation ID. It goes in the request options, the second argument to `client.messages.create`, under `openTelemetry.conversationId`. The first argument is the request body and holds only the request itself.

```typescript
const message = await client.messages.create(
  {
    model: "claude-opus-5-6",
    max_tokens: 1024,
    messages: [{ role: "user", content: "Suggest a seating plan for 80 guests" }],
  },
  { openTelemetry: { conversationId: "conv_42" } },
);
```

The option applies to that one call, so the assistant passes the thread's ID again on each request in the thread.